**`id`, `name` and `issuer_url` in `anthropic_federation_issuers`**

Each entry in the `items` list of the `anthropic_federation_issuers` data source, part of the Anthropic Terraform provider, carries `id`, `name` and `issuer_url`. The `id` is the tagged ID of the federation issuer. The `name` is a slug identifier chosen by an admin. The `issuer_url` is the value of the `iss` claim, and incoming JWTs (JSON Web Tokens) must match it exactly.